**Sign-in methods that yield a verified address from Claude**

How a person logged in to Claude affects whether an app using the sign-in with Claude beta sees their address marked as verified. An emailed link or code counts when Anthropic sent it to that address and the person used it. Organization single sign-on counts when the address is on a verified domain of that organization. Google counts when it reports the address as verified. In these cases, with the `email` scope requested, the sign-in's ID token has `email_verified` set to `true`.